Wen's retail analytics team uses Claude Platform on AWS. She copied a file lookup command from a friend who calls `api.anthropic.com` with a bearer token, but what Wen holds is an AWS access key, a secret key and a session token.

On Claude Platform on AWS, the Files API's Get File Metadata request goes to a regional host and is signed with AWS SigV4, the AWS request-signing scheme, under the service name `aws-external-anthropic`:

```bash
curl https://aws-external-anthropic.$AWS_REGION.api.aws/v1/files/$FILE_ID \
    -H 'anthropic-version: 2026-10-21' \
    --aws-sigv4 "aws:amz:$AWS_REGION:aws-external-anthropic" \
    --user "$AWS_ACCESS_KEY_ID:$AWS_SECRET_ACCESS_KEY" \
    -H "x-amz-security-token: $AWS_SESSION_TOKEN" \
    -H "anthropic-workspace-id: $ANTHROPIC_AWS_WORKSPACE_ID"
```

The region appears twice, in the hostname and in the `--aws-sigv4` string. Her access key and secret go in `--user`, the session token goes in `x-amz-security-token`, and the workspace ID is sent in the `anthropic-workspace-id` header. The reply is the file's `FileMetadata` object.